Three months after shipping Claude-based moderation on a home-repair Q&A site, the developer edits the prompt whenever one bad post catches her eye. She has no way to tell whether the edits help.

Anthropic recommends two ongoing practices for content moderation deployed on the Claude API. The first is analyzing moderated content: keep track of the types of content being flagged, to identify trends and potential areas for improvement. If her prompt follows Anthropic's examples, Claude's JSON reply includes a `categories` list of violated categories that she can record for each flagged post.

The second is continuous evaluation. Assess the system's performance regularly with metrics such as precision and recall, and use that data to refine three things iteratively: the moderation prompts, the keywords and the assessment criteria. Her next prompt edit would then follow from the tracked numbers and be checked at the next assessment.